**Q: Is there a way to test whether I'm serving my MCP Server Card properly? We also list about 30 servers for our domain.**

Use **Server Card Hosting Checks** in the MCP Inspector web client, 2.21.0 or later. It's a per-check report on how a Server Card (the JSON document describing a remote MCP server) is served. Two controls open it: **Run hosting checks** in the Server Card section of **Connection Info**, and **Check** on the split button of the **Import from Server Card…** dialog.

For a domain, the report covers its AI Catalog, the list at `/.well-known/ai-catalog.json`, plus the first 20 cards listed there. With about 30 entries, the cards beyond the first 20 will be reported as skipped.